**Plugin versions and their two pointers**

A version, in the Claude Enterprise Plugins API, is the immutable result of one upload. Each upload creates a new one, regardless of whether it came through the API, through claude.ai or through a Git synchronization. The plugin object tracks its versions with `latest_version_id`, which identifies the newest, and `served_version_id`, which identifies the one members are served. The two values can differ:

```json
"served_version_id": "pluginver_01Km7tL4pR9xF5sU2zV3jP6q",
"latest_version_id": "pluginver_01Jd5sK2nQ8wE4rT6yU1iO3p"
```